A background job in a farm-equipment rental service pushes weather alerts to its booking agent every few minutes. Some pushes fail, always while the agent is waiting on an availability check. The developer tried attaching a short customer-style message to the alert, and those requests failed too.

The alerts are `system.message` events, which add system-level context to a Claude Managed Agents (beta) session on a model that supports them. While the session is idle with stop reason `requires_action`, the API rejects a `system.message` sent alone or with a `user.message` until the pending tool events are resolved. Either hold the alert until then, or place it after a tool result event in the same request.

A session with async tools can accept a `user.message` with the `system.message` after it in this state. In Python, the `events` list looks like this:

```python
events=[
    {"type": "user.message", "content": [{"type": "text", "text": "Any update?"}]},
    {"type": "system.message", "content": [{"type": "text", "text": "Storm expected at 3 pm."}]},
]
```